Each symptom of a failing user profile call on Claude Models on Google Cloud (Anthropic managed) points to an outdated SDK. `NotImplementedError` means a Ruby client older than 2.3.0. Finding nothing but `client.Beta.UserProfiles` means Go older than 2.3.0. A request that lands on the workspace URL comes from PHP below 1.3.0, C# `Anthropic.GoogleCloud` below 1.0.1, Java below 3.3.0, Python below 2.3.0 or TypeScript `@anthropic-ai/google-cloud-sdk` below 1.1.1. Upgrading to the latest SDK client is one fix; addressing the organization-level base URL is the other.